The Messages API is the only API listed for interleaved thinking on Claude Models on Google Cloud (Google managed), Microsoft Foundry (hosted on Anthropic) and Microsoft Foundry (hosted on Azure). None of the three has a Managed Agents entry for the feature, which lets Claude think between tool calls. Managed Agents entries do exist for the Claude API, Claude Platform on AWS and Claude Models on Google Cloud (Anthropic managed).